**False edits in git diffs on a self-hosted runner**

*Question:* On our Claude Code self-hosted runner, diffs sometimes fail or list edits nobody made. These sessions don't have workspace trust. What's going on?

*Answer:* Claude Code 2.1.348 (December 15, 2026) made a breaking change here. On the self-hosted runner, git reads without workspace trust were changed to skip most of a clone's filters. Plain Git LFS is the exception and is not skipped. With the other filters out of the picture, diffs can fail or show false edits, which fits what you're seeing. Partial clones are affected too: they may need a full fetch, so try that if the affected clone is partial.